An unforeseen flood or drought can make a community-based model of service provision more effective than the mobile outreach program a humanitarian organization originally proposed. Changing course at that point can be hard, because funding depends on extensive advance planning and the proposed program gets delivered even when conditions have shifted. This is the reason data agility matters so much in humanitarian work, according to Kristy Crabtree, Global Lead of Technology for Programs at the International Rescue Committee (IRC). She gave the example in Anthropic's Q&A about the IRC's Burkina Faso pilot with Claude.